Wei wants a code review saved to a file so that he can read it later, and runs this in a folder he cloned a minute ago:

```bash
claude ultrareview --json > findings.json
```

No review happens. The run exits with code 1 and `Error: Workspace not trusted`.

Claude Code's `claude ultrareview` subcommand needs the folder to be trusted, and in an untrusted folder it has to ask. It can't ask when its standard input or standard output isn't a terminal. Sending output to `findings.json` means standard output isn't a terminal, so the run stops before the review starts.

Since this is his own machine, Wei runs `claude` in that folder, accepts the workspace trust dialog, and then reruns the same command with the redirection.